A machine learning lead must pick one default model for an in-house agent and wants to see how another company settled the question with its own tests. Block did this for codename goose, its open source AI agent. In Block's benchmark tests, as reported in Anthropic's case study, Claude 3.5 Sonnet became the only model to consistently achieve 100% success. After rigorous benchmarking, Block found that Claude had consistently outperformed other models in goose to date. Bradley Axen, Block's Principal Data and Machine Learning Engineer, put the scope plainly: "For the tasks we care about measuring specifically, the Claude family has performed the best." The lead should read the result with that scope in mind. These were Block's own benchmarks, covering tasks Block chose to measure, and the finding held as of the case study.